**A 1M context window is a 1M context window, right? My chunking code assumes the same amount of text fits in every Claude model that advertises it.**

The token count matches, but the amount of text doesn't. A tokenizer is what splits text into tokens, and a new one arrived with Claude Opus 4.7. Claude Opus 4.6 came before that change, so its 1M-token window holds about 750k words. On the current tokenizer, 1M tokens covers roughly 555k words, or 2.5M Unicode characters. If your code sizes chunks by word count and was tuned for Claude Opus 4.6, a 650k-word input sits under that model's estimate yet exceeds the estimate for a model on the current tokenizer. Both word figures are approximations.